# One name, two settings: `workspace_id` in the Anthropic Terraform provider

The name `workspace_id` can appear in a provider block and in a profile file, and the two mean different things on the Claude API.

The provider's own arguments, `organization_id` and `workspace_id`, come from the provider block and nowhere else. Settings of the same names in a profile file are part of the credential, as are the federation environment variables `ANTHROPIC_ORGANIZATION_ID` and `ANTHROPIC_WORKSPACE_ID`. In a profile, `workspace_id` says which workspace to sign in to.

In the provider block, `workspace_id` is normally a check. The credential fixes where the provider acts, and the provider stops with an error when that workspace differs from the argument. Each credential type arrives at its workspace differently:

- **A federation profile** acts in its rule's workspace. When the rule spans all workspaces or more than one, the profile file's `workspace_id` decides, and the provider block's value doesn't.
- **A login** acts in the workspace chosen during sign-in, or in the organization's default workspace when none was chosen.
- **A workspace-scoped Developer API key** acts in the workspace it is scoped to.

The first two entries don't apply when the credential's only OAuth scope is `org:admin`.

One credential type reverses the rule. Some personal keys and service account keys are scoped to the whole organization. Without `workspace_id` in the block, the provider handles such a key as an organization-level credential. With the argument, the key acts in the named workspace, and it can also manage the organization resources that accept it. The provider stops with an error if the key can't use the workspace named.